The Actions OIDC token is the JWT that a GitHub Actions CI workflow presents in Workload Identity Federation, where a signed identity token is exchanged for a short-lived Claude API access token. Other providers supply the JWT differently. On Google Cloud, the workload presents a Google-signed identity token obtained from the metadata server. With Okta, a service application uses the client-credentials flow.